**Glossary: identifiers around custom tools in Claude Managed Agents (TypeScript SDK)**

These names come up when a TypeScript client lets the session tool runner, `client.beta.sessions.events.toolRunner(...)`, execute an agent's custom tool calls.

**`betaZodTool`**: The helper that builds a tool for the runner from four fields: `name`, `description`, `inputSchema` and `run`. Its two imports are:

```typescript
import { betaZodTool } from "@anthropic-ai/sdk/helpers/beta/zod";
import { z } from "zod/v4";
```

**`name`**: The string that matches the custom tool declared on the agent. An agent that declares `run_tests` needs a runner tool that is also called `run_tests`.

**`inputSchema`**: A Zod object describing the tool's input, for example `z.object({ test_path: z.string() })`.

**`run`**: The async function whose return value is the tool's result, for example `async () => "All 42 tests passed."`.

**`maxIdleMs`**: An option passed to `toolRunner` next to `tools`. The value `0` means that the runner has no idle timeout.

**`runner`**: By convention, the variable holding what `toolRunner` returns. It is an async iterable, and each item is a tool call.

**`call.isError` and `call.name`**: Properties of those items, enough to report a failed call:

```typescript
for await (const call of runner) if (call.isError) console.error(`${call.name} failed`);
```

**`evaluated_permission`**: A field on tool-use events. The value `"ask"` marks a call that is paused and will stay paused until the client sends a decision.

**`always_ask`**: A permission policy under which a tool call is evaluated as `"ask"`.

**`auto`**: A permission policy under which a call is evaluated as `"ask"` when no determination was reached. A client whose agent uses `auto` therefore needs code for paused calls as well.